**One point over the floor at medium effort. Promote it?**

Run it a second time first. In a Claude API cost search over model tiers and effort levels, the incumbent is the passing configuration whose cost prunes the remaining candidates. A cell whose margin over the quality floor sits inside the noise bar (the score variation between repeat runs) needs at least two runs before it takes that role. A measured frontier-hard eval produced this exact case: the entry cell at low effort failed the floor, and the same tier at medium effort passed by one point, inside the noise bar. A false pass is the expensive error, because a lucky score sets the cost ceiling and can prune the true winner.